The Expensify listing in the Claude marketplace offers the Expensify MCP server, a connector between Claude and a user's Expensify account. Its one-line description reads "Search and analyze your Expensify data". The server links Claude directly to the account, so that the person who owns the account can search and analyze what is stored there from within Claude. The listing includes an "Add to Claude" link.